**Who can be assigned or mentioned in Jira Cloud**

Typeahead suggestions for an @-mention come from `GET /rest/api/3/user/picker`, and a result that covers groups as well as users comes from `GET /rest/api/3/groupuserpicker`; each accepts `query`. Assignment has its own searches. With several project keys, pass `query` and `projectKeys` to `GET /rest/api/3/user/assignable/multiProjectSearch`. With one `project` or one `issueKey`, send it along with `query` to `GET /rest/api/3/user/assignable/search`. All four Jira Cloud REST API endpoints appear in the `jira-api` skill of Anthropic's Jira plugin, in the anthropics/claude-tag-plugins repository.